The word "Hello", when the Claude API streams it over raw HTTP, sits one level down in the JSON of a Server-Sent Event:

```
{"type":"content_block_delta","index":0,"delta":{"type":"text_delta","text":"Hello"}}
```

Two `type` fields are present. The outer one names the event, and the inner one, within `delta`, says what kind of increment it carries. A client reading the reply's text picks out events named `content_block_delta` whose inner type is `text_delta` and takes the `text` value.